While drawing a data-flow diagram for a recipe-import app, a developer gets stuck on one box. The app sends recipe text to Claude along with a description of the JSON shape it wants back, and he doesn't know which of those pieces is kept afterward.

The app uses structured outputs on Claude Platform, which constrain Claude's output to a JSON schema. The feature has qualified eligibility for zero data retention (ZDR), and restrictions apply to Covered Models. Prompts and Claude's outputs are not stored. The JSON schema alone is cached, for up to 24 hours since its last use.

In his diagram, the recipe text and the parsed result are therefore unstored, while the schema is a cached item, subject to the Covered Models restrictions. If he later adds `strict: true` to a tool, the same terms hold, because strict tool use runs through the same grammar pipeline.